**Decision Guide: Fitting an Interview Guide to a Specific Role**

Several choices arise when an interview guide is prepared for a particular opening. The answers below come from the interview guide reference in the job-post-builder skill of Anthropic's small-business plugin.

**Which stage does the guide cover?** It may serve a phone screen, a full loop or another stage. Whichever it is, the stage is stated in the Role Summary, the one paragraph that opens the guide and reminds interviewers what the company is hiring for and why.

**Which competencies belong in it?** The reference lists six typical areas and says to adapt them to the role:

- Communication & stakeholder management
- Problem-solving & analytical thinking
- Ownership & accountability
- Collaboration & influence
- Domain/technical skills
- Adaptability & learning

**Behavioral or situational questions?** A behavioral question asks about the past and opens with words like "Tell me about a time..." The reference says this type surfaces real evidence, not hypotheticals. A situational question opens with words like "What would you do if..." It is fine for roles where the candidate has no prior experience in that specific domain.

**Which scores need written descriptions?** The rubric runs from 1 to 5, and the reference calls for behavioral anchors at 1, 3 and 5. An anchor describes what a candidate at that score looks like, and a set is written for every competency in the guide. The reasons given are that anchors create a shared frame of reference among interviewers, prevent grade inflation, and keep interviewers from relying only on their gut.